**`triage_options` in the vulnerability detection agent**

`triage_options` is the `ClaudeAgentOptions` object for the triage step of the Claude Cookbook vulnerability detection agent (Python Claude Agent SDK, published April 22, 2026). It points `cwd` at the target directory, allows `Read` and `Grep` so the agent can re-read the code, and disallows `Bash`. The system prompt keeps Claude Code's preset and appends `ENGAGEMENT_CONTEXT`, a text block recording the assessment's scope. `MODEL_NAME` is `"claude-opus-4-7"`.

```python
triage_options = ClaudeAgentOptions(
    model=MODEL_NAME,
    cwd=str(TARGET_DIR),
    system_prompt={"type": "preset", "preset": "claude_code", "append": ENGAGEMENT_CONTEXT},
    allowed_tools=["Read", "Grep"],
    disallowed_tools=["Bash"],
)
```